**Moving a Claude beta between platforms**

An application that moves from the Claude API to another platform keeps the same name for an experimental feature, provided the new platform accepts that beta, which some may not. For Claude in Microsoft Foundry, Claude Platform on AWS, and Claude Models on Google Cloud in either its Google managed or Anthropic managed form, the name also travels the same way. It is sent in the `anthropic-beta` header.